`status.reason` and `enforcement_action` can both be `null` in a Safety Case file, the JSON investigation request of Enterprise Frontier Safeguards (beta), but they behave differently. The first is present only when `status.type` is `closed`, and `null` there means Anthropic gave no reason for closing. The second, when it isn't `null`, is an object whose `type` names an action Anthropic took before sending the case. Raise an alert for every `enforcement_action` value other than `null`.